A comic-lettering application magnifies the page when Ctrl is held and the mouse wheel turns. The developer automating it assumes that a wheel action needs a pixel distance plus a separate key press.

One member of the Claude API's computer use toolset covers it. In `computer_toolset_20260801`, available on Claude Opus 5.5, `scroll` needs two inputs. `scroll_direction` is `"up"`, `"down"`, `"left"` or `"right"`. `scroll_amount` counts clicks of the scroll wheel, not pixels. Two more inputs are optional: `coordinate`, which defaults to the current cursor position, and `text`, which names modifier keys held only during that scroll.

The `input` for three wheel clicks with Ctrl held over the page is:

```json
{
  "coordinate": [500, 400],
  "scroll_direction": "up",
  "scroll_amount": 3,
  "text": "ctrl"
}
```

The application's handler turns `scroll_amount` into that many wheel clicks in its own environment.